**Q: I only have Shopify connected, no CRM and no payment processor. I think that's still enough for a skill in Anthropic's Small Business plugin that asks for "a CRM, a payments connector, or a storefront." Am I reading that right?**

You are. In the plugin's connector map, a storefront means Shopify or Square, and a storefront on its own satisfies any gate (a skill's connector requirement) written as "a CRM, a payments connector, or a storefront." The reason given is that order history shows who bought what and when. The `review-reputation` skill has a requirement of this form, so Shopify alone opens its connected path.